The QuickBooks connector cannot write purchases, according to the QuickBooks report traps file in Anthropic's Small Business plugin. Its write surface is sales-side only: invoices, estimates, customers, products, payment links, recurring invoices and payroll. It has no create-bill, create-vendor or create-expense tool. The plugin's skills must therefore never offer to enter a bill, create a vendor or record an expense in QuickBooks. They can only read those records and stage the work elsewhere.